**Q: "Invalid API key" in Claude Code. Checklist?**

Work through these:

1. Look for typos in the key.
2. Open the Console and confirm the key hasn't been revoked.
3. If the key comes from an `apiKeyHelper` script (the setting that runs a command to fetch a key), execute that script yourself and verify it writes a valid key to stdout.
4. Run `/status` inside Claude Code to see which credential source is really in use.

If you'd rather authenticate with your Claude subscription than with a key, unset `ANTHROPIC_API_KEY` and then run `/login`. It's also worth running `env | grep ANTHROPIC` in that shell, since a project `.env` file may have loaded a stale key.